Humans get restricted and automation does not: that is the real effect when an organization limits manual Claude Tag edits in claude.ai and Slack. A Terraform configuration or script gets the same answer from every endpoint of the Claude Tag API (beta, Claude Enterprise only) before and after the restriction starts. The feature is Claude Tag read-only mode, and claude.ai lists it under a label that implies the opposite, **API / Terraform read-only mode**.